Eight main sections and two appendices make up a first-draft investigation memo. Executive Summary leads, followed by Background and Scope, Methodology, Factual Findings, Credibility Assessment, Relevant Policies, Conclusions and Recommendations. Appendix A holds the Chronology of Events and Appendix B holds Documents Reviewed. Above them sit a work-product header that varies with the user's role and a heading block marked PRELIMINARY DRAFT, where the attorney supplies To and From. This layout is the memo template of the internal-investigation skill in Anthropic's employment-legal plugin (claude-for-legal repository), which describes it as standard internal investigation memorandum practice.